**Running a script and reading a template by absolute path**

A Claude Code plugin command can run a bundled script through inline bash and pull in a bundled file through an @ reference, and both can end up with the plugin's absolute path. In the plugin-dev plugin's command-development reference, the expanded forms look like this:

```
!`node /path/to/plugins/plugin-name/scripts/analyze.js`
@/path/to/plugins/plugin-name/templates/report.md
```

The author does not type `/path/to/plugins/plugin-name` in either line. That portion is filled in from the environment variable `${CLAUDE_PLUGIN_ROOT}`, written in the command file as follows:

```markdown
!`node ${CLAUDE_PLUGIN_ROOT}/scripts/analyze.js`
@${CLAUDE_PLUGIN_ROOT}/templates/report.md
```